The `type` field is the only required part of an `agent_toolset_20260401` entry in Claude Managed Agents, and an entry holding nothing else enables every one of the toolset's eight built-in tools:

```json
{ "type": "agent_toolset_20260401" }
```

Those eight are `bash`, `read`, `write`, `edit`, `glob`, `grep`, `web_fetch` and `web_search`. The last two come along with the rest, so an agent declared this way can search the web and fetch URLs. To withhold them, add a `configs` array of per-tool overrides that sets `enabled` to `false` for both web tools.